A beekeeping-supply shop's developer copies a helper into her shell profile so that any curl call can borrow her Claude API login:

```sh
TOKEN=$(ant auth print-credentials)
```

Every request sent with `Authorization: Bearer $TOKEN` then fails oddly, returning nothing at all or an HTTP/2 protocol error. The helper is the cause. `ant` is Anthropic's command-line tool for the Claude API, and `ant auth print-credentials` without a flag writes out the whole credentials JSON document. The header therefore carries a block of JSON where a single token belongs. The `--access-token` flag prints only the bare token, and it should be used every time a header is built:

```sh
TOKEN=$(ant auth print-credentials --access-token)
```

With that change, `Authorization: Bearer $TOKEN` holds the OAuth access token alone.